**Briefing: the Zoho Books data behind a month-end-prep packet**

This briefing covers the data that Claude reads through the Zoho Books connector when running the month-end-prep skill from Anthropic's Small Business plugin.

**Access.** Each call needs `organization_id`. Claude obtains it a single time, from `list_organizations` or from `get_organization`, and reuses it. The second tool also returns the locale fields.

**Coverage.** The skill's Zoho Books reference says that the connector holds:
- invoices, estimates, sales orders and customer payments;
- expenses and purchase orders;
- bank and cash accounts, with balances and an uncategorised count;
- customer and vendor contacts, with a 1099 flag;
- the chart of accounts with balances, through `list_chart_of_accounts` with `showbalance`;
- the organisation record of country, currency and fiscal year start.

**Reading a document.** `total` is the document total, and `balance` is the part still unpaid. State is held in `status` and `current_sub_status`; an `overdue` document carries `due_days` as text, for example "Overdue by 323 days". `has_attachment` shows whether a receipt or document is attached. Invoice chase history sits in `reminders_sent` and `last_reminder_sent_date`. Currency is per document, through `currency_code` and `exchange_rate`, and fields that match `bcy_*` are in the base currency.

**A caution on cash.** Among the accounts returned by `list_bank_accounts` is `Undeposited Funds`, which is a cash account and not a bank. When its balance is large at month end, customers have paid but the money has not yet been deposited. The skill tells Claude to name that balance as an open item and not to present it as cash on hand.